**Q: I need to see which channels a Zoom Team Chat shared space has and then shuffle some around. The docs list I skimmed had an "update" operation for channels, but nothing named "move". What should I call?**

That "update" operation is the move. In the Zoom Team Chat API, `PATCH /chat/spaces/{spaceId}/channels` carries the operation ID `updateSharedSpaceChannels`, and its summary in the Team Chat reference of the partner-built Zoom plugin for Claude is "Move shared space channels". To view the channels first, send `GET` to the same path, which lists the shared space's channels under the operation ID `listSharedSpaceChannels`.

```
GET   /chat/spaces/{spaceId}/channels
PATCH /chat/spaces/{spaceId}/channels
```